Noor develops a transit app and has Claude Code following a public vehicle-position feed over a WebSocket. Some updates show up as a short bracketed line with no content, and once the stream stopped altogether after a huge update.

Both follow from how the Monitor tool, Claude Code's background watcher, treats socket activity:

- A text message becomes a single event, even if it spans several lines.
- A binary message reaches Claude only as a placeholder line, such as `[binary frame, 512 bytes]`.
- A message larger than 1 MiB ends the watch.
- A socket close ends the watch, and Claude receives the close code.

Her bracketed lines were binary messages, and an update over 1 MiB would explain the stop. Where a filtered feed exists, such as one for a single route, she should subscribe to that.